# Comparison: how Comcast and Booz Allen used Claude Mythos Preview

Both companies took part in Project Glasswing, Anthropic's limited access program for defenders of critical infrastructure. The details come from Anthropic's article of October 6, 2026.

| | Comcast | Booz Allen |
|---|---|---|
| Business | Global media and technology company | Builds and deploys technology for defense, civil, national security and commercial missions |
| Use of Claude Mythos Preview | Assessment that identified a critical vulnerability | Reviewing far more software than a fixed-length assessment normally allows, and finding weaknesses that could be chained |
| Reported scale | 258 business-critical systems, approximately 170 million lines of code | Eight production systems across 138 repositories, one analyst, twelve days |
| Featured flaw | Authentication vulnerability in a public-facing platform | Unprotected security key in power-on code |

**The flaws.** Comcast's issue could have let an attacker bypass authentication controls, and it was remediated before any evidence of exploitation was observed. In the Booz Allen case, a Claude Mythos-class model examined code that runs before the operating system loads and uses a stored key to decide whether a device locks or erases itself. The operating system could substitute a key an attacker controlled, postponing that step indefinitely and leaving a lost, stolen or compromised device fully accessible.

**Booz Allen's figures and caution.** The twelve-day figure comes from Brad Medairy, President of National Cybersecurity at Booz Allen, who said a review at that scale would have taken several months with a larger team without Mythos. He added that teams still need to validate findings, deduplicate systemic patterns and route issues to the right owners. Medairy also said Booz Allen's research shows that frontier models have the ability to autonomously execute the full cyber kill chain, and that organizations must operate continuous cyber security reviews and defenses to keep pace.